**Q: My verifier agent's prompt just asks whether the output is good. That should still catch the bad drafts, right?**

Not according to Anthropic. Its April 2026 article on multi-agent coordination patterns discusses the generator-verifier pattern, where one agent produces output and another evaluates it, and says the verifier is only as good as its criteria. A verifier told only to check whether output is good, with no further criteria, will rubber-stamp the generator's output. Anthropic says the most frequent way teams fail is by implementing the loop without defining what verification means, which creates the illusion of quality control without the substance. Anthropic refers to this as the "early victory problem" and discussed it in an earlier post on multi-agent systems.